Hooks in Claude Code are scripts that run at key moments, triggered by events. Most teams treat them as a way to stop Claude from doing something wrong, but Anthropic's May 14, 2026 article on large codebases says their more valuable use is continuous improvement. A stop hook can reflect on what happened in a session and propose updates to CLAUDE.md, the context file read at every session start, while the context is still fresh. A start hook can load team-specific context dynamically, giving each developer the right setup for their module with no manual configuration.